**Setting a calendar reminder. Our Claude Enterprise MCP tunnel runs on "Your own CA", so when does the CA need swapping?**

Put the reminder more than 90 days ahead of the expiry date. The certificate authority (CA) that you generate with OpenSSL for the "Your own CA" option gets `-days 1825`, which makes it valid for 5 years from creation. Replacement has to happen while over 90 days of that validity are still left, so the real deadline is the expiry date minus 90 days, and you should finish before it. These numbers apply to the CA you create yourself for this option.